A staff attorney at a small software company handles online copyright disputes from every side. Some weeks she wants copied material removed, and other weeks a complaint lands on her own company's content. She wants one command for all of it.

The takedown skill, `/ip-legal:takedown`, covers these jobs. It belongs to the ip-legal (IP Counsel) plugin in Anthropic's GitHub repository anthropics/claude-for-legal. It drafts a DMCA takedown notice, triages a takedown notice she received, or drafts a §512(g) counter-notice. Its argument hint is `<--send | --respond | --counter> [context or path to incoming notice]`, so she picks a flag and may add context or a file path. To triage a notice saved as a PDF, she types:

```
/ip-legal:takedown --respond ~/Downloads/youtube-takedown-notice.pdf
```

The plugin treats every output as a draft for attorney review and not as a legal conclusion.